The notes Claude writes after rewriting a legacy module with `modernize-transform` count only as Claude's own evidence, in the view of the code-modernization plugin for Claude Code. An independent second look is supplied separately. That check runs the tests again, repeats the comparison between old and new outputs, throws inputs at the module that were not tried before, and ends in a single verdict. The command that performs it is `/code-modernization:modernize-verify $system $module`, where the arguments name the system and the transformed module.